**Q: The Claude connectors directory opened to all users at launch, so someone without a paid plan could connect remote services like Notion or Stripe, correct?**

That's mistaken. At its launch on July 14, 2025, the directory of tools that connect to Claude was available to all Claude users on web and desktop. Anthropic placed a limit on one category, though: connectors to remote apps and services were available to paid plan users only. Notion and Stripe were among the remote services that Anthropic named, so their connectors fell under that limit. Local desktop extensions had their own access route, and they were available through the Claude Desktop app.